REVIEW.md in anthropics/anthropic-cli, the repository of the `ant` CLI, tells reviewers to leave certain things unreported. Control characters in a returned error are one, because `cmd/ant/main.go` escapes them when it prints the error. A missing `t.Parallel()` is another, in a test that uses `t.Setenv` or the package-level `Command`. A third is this line under Chores in `CHANGELOG.md`:

```
bump go sdk
```